If you already hold an Amazon Bedrock private offer, talk to your Anthropic or AWS account representative ahead of sign-up. The purpose of that early conversation is to have discounted pricing in effect when you send your first request. Anything used earlier than acceptance stays undiscounted, because no retroactive adjustment is possible for private offers on Claude Platform on AWS.